**Q: Does Claude Desktop work with the `eu` and `us` Vertex AI endpoints, and what are they for?**

It does, in third-party (3P) deployments. Claude Desktop v1.21459.0, released 2026-07-14, added support for the `eu` and `us` multi-region Vertex AI endpoints. That release described these endpoints as required for the newest models with EU and US data residency. In practice, a 3P deployment on Vertex AI that pairs the newest models with EU or US data residency needs these multi-region endpoints, and v1.21459.0 is the Claude Desktop version that introduced support for them.